# Glossary: how Asana API objects refer to one another

These entries are based on the asana-api skill's reference in Anthropic's claude-tag-plugins repository, which covers the Asana REST API.

**gid.** A gid is the string that identifies an Asana resource. Requests reference resources by gid rather than by name, and the legacy numeric `id` no longer exists. To go from a name to a gid, query the list endpoints for workspaces, projects, users or tags first.

**me.** The literal `me` stands for the authenticated user in most user-valued params. Examples are `assignee=me` and `assignee.any=me`.

**Tag.** A tag is created through `POST /tags`, whose `data` body holds `name` and `workspace`. Putting it on a task or taking it off requires its gid: both `POST /tasks/{task_gid}/addTag` and `POST /tasks/{task_gid}/removeTag` expect that value as `tag`. `GET /workspaces/{workspace_gid}/tags` lists a workspace's tags, and `GET /tags/{tag_gid}/tasks` returns the tasks that carry one.

**Subtask.** A subtask is made with `POST /tasks/{task_gid}/subtasks` and inherits its workspace from the parent task. A `GET` on that path lists a task's subtasks.

**Dependencies and dependents.** Both link tasks by task gid. `POST /tasks/{task_gid}/addDependencies` reads `dependencies` from the `data` body, and `addDependents` reads `dependents`. Their counterparts are `removeDependencies` and `removeDependents`.

**Enum option.** An enum option is one choice in a custom field, listed under `enum_options` by `GET /custom_fields/{custom_field_gid}`. Its gid is the value placed in `data.custom_fields` on `PUT /tasks/{gid}` to select it.